Most Messages API calls in a Python codebase survive a move from Claude Models on Google Cloud (Anthropic managed) to Claude Models on Google Cloud (Google managed) untouched. The exceptions are model IDs for models earlier than Claude 4.6 and unsupported features. The edits fall on the import and the constructor. Where the old code had `from anthropic import AnthropicGoogleCloud` and `client = AnthropicGoogleCloud()` with no arguments, the new code supplies your project ID and a region, here the global endpoint, to `AnthropicVertex`:

```python
from anthropic import AnthropicVertex

project_id = "MY_PROJECT_ID"
region = "global"

client = AnthropicVertex(project_id=project_id, region=region)
```